Fallback credit is what your own retry code redeems to avoid paying for a second cache write when it resends a refused Claude API request to another model. A refusal from Claude Haiku 5.5 has no such credit. That model also limits the retry approaches: client-side fallback (an SDK client setting, in beta) and your own retry work, while server-side fallback (in beta, retrying inside one request) doesn't.